A team that moves a workload from `claude-haiku-5-5` to `claude-opus-5-6` does not need to check whether the new model can still be traced. The choice of Claude model places no limit on recording requests as traces, meaning full records of each request through a system. The feature that produces those records on Claude Platform is OpenTelemetry tracing, and it supports all Claude models.